"The log says authenticated, so we're done," writes a developer who has linked a theater's seat-booking MCP server to claude.ai. A teammate asks what that word actually covers.

In a Claude Enterprise MCP tunnel, a `relay authenticated` line in the tunnel client's log shows that Anthropic accepted the connect token. A healthy result has those lines listing the route names, with no `at capacity` line. On Docker Compose, in the deployment directory:

```bash
docker compose logs tunnel-client | grep -E "relay authenticated|at capacity"
```

The lines leave two things unproven: that the connection is current, and that the domain and certificate are correct. When the server has a connector, the developer should also test the tunnel with a tool call, in which an organization member asks Claude to use one of the connector's tools. Research preview tunnels need release 3.0.0 or later for this check.